Paper arithmetic with the rate card is a step taken before spending anything in an eval-driven cost-reduction search for a Claude-powered app. The rate card is the list of prices, and the arithmetic means working out on paper what a candidate configuration would cost at those prices. This calculation can exclude whole configurations with zero eval runs, so they leave the search before any money is spent measuring them.